A developer on a customer support platform has been told to add Zoom co-browsing to the company's site. She needs an example to start from, and she also needs to see how tokens are generated for it. The product is Zoom's Cobrowse SDK, and the repository list in the Zoom plugin for Claude (Anthropic's knowledge-work-plugins repository) names two official Zoom samples for it. `CobrowseSDK-Quickstart` is the Cobrowse SDK quickstart, at github.com/zoom/CobrowseSDK-Quickstart. `cobrowsesdk-auth-endpoint-sample` handles JWT (JSON Web Token) generation for Cobrowse, at github.com/zoom/cobrowsesdk-auth-endpoint-sample. The first answers her question about getting started, and the second answers her question about tokens.